**Comparing named deployments of AI agents in finance**

Several organizations appear by name in "Building AI agents for financial services," which Anthropic published on October 30, 2025. The results below are as Anthropic reported them on that date.

| Organization | What was deployed | Reported outcome |
|---|---|---|
| Norges Bank Investment Management (NBIM) | Claude, used by employees for analytical and operational tasks | Hundreds of cumulative hours saved per week |
| Intuit TurboTax | An AI financial assistant powered by Claude that generates tax explanations for millions of customers | Higher customer ratings than the non-Claude experiences of the previous tax season |
| Brex | AI anomaly detection powered by Claude | 100% of transactions reviewed |
| Block and Campfire | AI agents for internal teams | Teams amplified rather than replaced |

The deployments serve different people. TurboTax's assistant faces customers directly, whereas the others support staff. At Brex, the system helps financial professionals by proactively grouping related expenses, flagging policy concerns and providing explanations along with recommended actions.

Each outcome is also measured differently. NBIM's figure is time, summed across employees. TurboTax's is a rating, compared with the prior season. Brex's is coverage. For organizations like Block and Campfire, Anthropic lists tasks instead of numbers: design teams turn ideas into working prototypes without coding barriers, operations teams automate case ticket closure, and accounting teams query financial data through natural language, perform flux analyses and access audit support.